Compilation stops with a complaint about missing arguments in a status checker for a wedding photography studio's bulk captioning job. The developer passed a context and the job's ID, had no options to set, and assumed that two arguments were enough.

The job runs on the Message Batches API, Claude Platform's asynchronous processor for Messages API requests. In the Go SDK, every `client.Messages.Batches` service method takes a params struct after the batch ID, even when that struct is empty. An empty literal of the matching type completes each call:

```go
batch, err := client.Messages.Batches.Get(ctx, id, anthropic.MessageBatchGetParams{})

stream := client.Messages.Batches.ResultsStreaming(ctx, id, anthropic.MessageBatchResultsParams{})

canceled, err := client.Messages.Batches.Cancel(ctx, id, anthropic.MessageBatchCancelParams{})
```

The struct type differs by method: `MessageBatchGetParams` goes with `Get`, `MessageBatchResultsParams` with `ResultsStreaming`, and `MessageBatchCancelParams` with `Cancel`.